Claude Opus 4.8 (`claude-opus-4-8`) lost fast mode on November 30, 2026, though the model itself stayed available. A request to it that includes this setting returns an error:

```text
speed: "fast"
```

There are two ways forward. Removing `speed` from requests keeps an application on Claude Opus 4.8, while migrating to Claude Opus 5.5 allows it to keep `speed: "fast"`. If fast mode requests can fall back to Claude Opus 4.8, check the fallback entry for that model as well.